Project chats in Claude Desktop on 3P can become read-only while the projects and tasks themselves remain: users see the conversation but cannot post to it. In that state, a thread removed by Free up space takes its files with it, and scheduled tasks go on running, paused projects included, unless `scheduledTasksEnabled` is off. This is what happens after an administrator turns off `projectCoordinatorEnabled`, the "Project coordinator" managed-configuration key.